Deciding whether a key in a Claude Managed Agents (beta) sandbox belongs to another organization takes two IDs. One identifies the organization running the session and appears as **Organization ID** in the Claude Console's Organization settings. The other identifies the key's owner. A mismatch makes it another organization's key, except when the owner is one of your trusted organizations. For any key other than a Claude Code routine token, get the owner's ID by making a Claude API call from outside the sandbox and reading the `anthropic-organization-id` header on the response.